**Revoke API Key (Claude API, beta)**

Revoke API Key is the beta endpoint of the Claude API that turns an API key off for good. The action can't be undone.

```
POST /v1/organizations/api_keys/{api_key_id}/revoke
```

It differs from Disable API Key, which also turns a key off but only until the key is enabled again. A disabled key can return to service through Enable API Key, while a revoked key has no way back.